A language-tutoring app's developer gave a Claude Opus 5.6 deployment in Microsoft Foundry a custom label, and a teammate's code still passes `claude-opus-5-6`. In Claude in Microsoft Foundry, the `model` parameter takes the **deployment name**. That name defaults to the model ID, but a custom name such as `my-claude-deployment` is used in place of the ID. It cannot be changed after creation, so the fix goes in the code. With the Python SDK:

```python
import os
from anthropic import AnthropicFoundry

client = AnthropicFoundry(
    api_key=os.environ.get("ANTHROPIC_FOUNDRY_API_KEY"),
    resource="example-resource",
)

message = client.messages.create(
    model="my-claude-deployment",
    max_tokens=1024,
    messages=[{"role": "user", "content": "Hello!"}],
)
```

Had the default name been kept, `model="claude-opus-5-6"` would be correct. Here `example-resource` stands for the team's Foundry resource name.